A freelance interior designer spends much of her week on calls with clients and contractors. She already works with Claude and would like her meeting notes to be part of those conversations, so that she can capture a call, look back at what was said, and pass the notes to someone else.

The Claude marketplace lists a plugin for this, called Meeting.ai. Its listing describes it in one line: "Record, read, and share your meeting notes with Claude." Those three verbs match her needs: recording a meeting, reading the notes afterward, and sharing them. To get it, she opens the listing at https://claude.com/marketplace/plugins/meeting-ai and chooses "Add to Claude", a link that opens in a new tab.